**Admin automation: IP allowlist and Connectors**

*I run our organization's admin scripts in Python. I'd love to stop handling the IP allowlist and connector requests by hand. Is there SDK coverage for either?*

Yes, for both. Version 2.19.0 (2026-12-09) of the Anthropic Python SDK added support for reading and replacing the IP allowlist. It also added three resources to the Admin API: Connectors, Connector Requests and Connector Request Blocks. If your scripts also deal with Claude Tag, that same release added endpoints for Claude Tag Bundle repositories and plugins. Note the two allowlist operations that the release named, which were reading the list and replacing it. Pin your scripts to 2.19.0 or later to use any of these.